**`products[]` accepts both Claude Tag spellings, responses use one**

`products[]` filters Usage and Cost Analytics API (beta) requests by product. For Claude Tag it takes either `claude-tag` or `claude_tag`. Responses are not so flexible: Claude Tag usage comes back as `product: "claude_tag"`. The legacy Claude Enterprise reports returned `product: "claude-tag"` for the same usage. A migrating integration can therefore leave its filter value alone, but any code that matches on the returned product has to switch to the underscore form.